**Choosing a Zoom Video SDK report endpoint: daily usage, telephone or webhook logs**

A developer working with the Zoom Video SDK API may need one of several reports. The reference file `video-sdk-api.md`, part of the rest-api skill in the partner-built Zoom plugin for Claude (anthropics/knowledge-work-plugins), gives each reporting operation a method, a path, a short summary and an operation ID, which is the name that identifies the operation. This guide covers three of those operations.

If the goal is the daily usage report, the request is `GET /videosdk/report/daily`. Its operation ID is `vsdkReportDaily`.

When the telephone report is what is wanted, call `GET /videosdk/report/telephone`, which is listed as `vsdkReportTelephone`.

For webhook logs, the endpoint is `GET /videosdk/report/webhook_logs`. Searching for it by the prefix that the other reports share will fail, because its operation ID is `getWebhookLogs`. No other operation under the Video SDK Reports tag has an ID that lacks the `vsdkReport` prefix.

| Need | Request | Operation ID |
|---|---|---|
| Daily usage report | `GET /videosdk/report/daily` | `vsdkReportDaily` |
| Telephone report | `GET /videosdk/report/telephone` | `vsdkReportTelephone` |
| Webhook logs | `GET /videosdk/report/webhook_logs` | `getWebhookLogs` |

Picking the endpoint does not settle the scopes. The reference notes that scope names are defined per operation and frequently use granular names, and it directs developers to check the API Hub operation page for the exact scopes before implementation.